**Q: I work with marketing, sales and product people. What did Anthropic suggest teams like those could do with the analysis tool in Claude.ai?**

Anthropic gave one example for each group when it launched the analysis tool, Claude.ai's built-in feature for writing and running JavaScript, on October 24, 2024. Marketers could upload customer interactions from across the full funnel, and Claude would surface opportunities to improve conversions. Sales teams could upload global sales data and receive country-specific performance analysis. Product managers could upload customer engagement data, which Claude would use to help inform sprint planning and development priorities. These were Anthropic's illustrative uses, and each began with a team uploading its own data.